`each_message` and `each_streaming` are the two blocks in the Claude Ruby SDK's beta tool runner where you can take over message history, meaning that your code assumes control of the conversation that the runner would otherwise manage. Reassigning `runner.params[:messages]` counts as a takeover only when the assignment runs inside one of these blocks. Calling `feed_messages` from inside either block takes over as well. The same reassignment made anywhere else, such as between `next_message` calls, is not a takeover.